**Analyst's notebook: a morning spent profiling a Claude API chatbot**

*Illustrative log. Tool: the Usage and Cost Analytics API.*

**09:10** Tokens first. Sent `GET /v1/organizations/analytics/usage` with `group_by[]=model`, `time_bucket_width=1d` and `limit=1000`. Set `starting_at` and `ending_at` to UTC midnights.

**09:25** Money next, from `GET /v1/organizations/analytics/cost`. Copied the two dates from the earlier request unchanged. The usage endpoint gives token counts and this one gives cost, and they only line up over an identical range.

**09:30** Grouped the cost read three ways: `group_by[]=model`, `group_by[]=cost_type`, `group_by[]=token_type`. The last of these shows how caching divides the spend.

**09:40** The summed `amount` looked enormous until I recalled the unit. The field is cents. Divided by 100 to get dollars.

**09:55** Compared the result with the chatbot's request code. The converted total is still roughly ten times my estimate, and one model in the rows is never called by the bot. Both point to a footprint mismatch.

**10:05** Likely cause: I applied no filters, so the figures span the whole organization, which includes colleagues' Claude Code and Console use.

**10:20** The bot has a workspace to itself. Reran both endpoints with `workspace_ids[]` set to it. The `api_key_ids[]` and `products[]` filters were the alternatives.

**10:35** The stray model is gone, and the total now sits at the same order of magnitude as the code-based estimate. Using these narrowed figures as the profile.